# Timeline of one run in Claude Managed Agents

This timeline follows a video-transcoding assistant built on Claude Managed Agents (beta).

**Before any run.** The agent, a persisted and versioned config holding the model, system prompt and tools, is created once with `POST /v1/agents`. No session can start without it. The returned ID is saved, and later changes go through `POST /v1/agents/{id}`, which updates the same agent.

**At session create.** `POST /v1/sessions` points at the saved agent:

```
agent: "agent_abc123"
```

This string form uses the latest version. Two more options are passed here. `async_tools` lets the agent keep working and answering messages while slow tool calls, such as a transcode, are running. `budget` sets a hard spending cap in cents, so "500" means $5.

**While it works.** The client streams the session's events and handles `tool_use`. With async tools, it answers each call as that call's event arrives. A client that only needs to hear about session state changes can use webhooks and avoid polling. The endpoint is registered in the Console, each delivery is checked with HMAC verification, and the thin payload is followed by a fetch for the details.

**If the cap is hit.** The session pauses with `budget_reached`. Changing or removing the budget resumes it.

**Afterwards.** The Console session viewer displays the transcript, per-tool stats, cost and threads, with no code required. Appending `?event={event_id}` to the viewer link points a colleague at one particular event.